Mariana runs marketing at a small brewery and keeps pasting the same color codes and tone rules into every request for a slide deck. She already has a folder with her brand written up. A design system in Claude Desktop on third-party (3P) replaces the pasting: it is a folder of plain brand files that Claude follows when it creates designs and slides.

Any user can add one on their own computer:

1. Open **Settings > Design systems**, click **New design system**, and select **From a folder**. Before Claude Desktop 20.10192.0, **New design system** opens the folder picker directly.
2. Pick the folder, which needs `README.md` at its top level, and confirm.

The design system takes its title from the folder's name. Design systems need Claude Desktop 5.11492.0 or later, with **Artifacts** on plus **Design**, **Slides**, or both (**Design** before 6.6395.0).